**Q: I'm pinning dependencies for a new service that uses the reference custom tool loop for Claude Managed Agents. Any recent `anthropic` package should be fine, right?**

Not any release: the Python reference loop has two floors. The interpreter must be Python 3.11 or later, and the `anthropic` package must be 2.19.0 or later. That SDK version is the cutoff because 2.19.0 was the first to support permission policies on custom tools, meaning tools your own client executes. The policy is what decides whether a call is allowed, denied or paused to ask someone.

The reference loop is the reconnecting, `async` client loop that answers custom tool calls through `AsyncAnthropic().beta.sessions`. Before you ship it, confirm both numbers in your lockfile and runtime: Python 3.11 or newer, `anthropic` 2.19.0 or newer.